**`SessionMessage.parent_tool_use_id` (Python Agent SDK)**

`parent_tool_use_id` is a `str | None` property of `SessionMessage`, the type that `get_session_messages()` returns in the Python Agent SDK. For a message from a subagent, it holds the id of the `Agent` tool-use block that spawned that subagent. It is `None` for messages of the main session, and it is also `None` in older sessions.

```python
from claude_agent_sdk import get_session_messages

for msg in get_session_messages("550e8400-e29b-41d4-a716-446655440000"):
    print(msg.uuid, msg.parent_tool_use_id)
```